An alert rule that looks only at recent `created_at` values can pass over an attestation change that reached the SIEM late. The daily 15-day re-read of the Compliance API Activity Feed, for instance, also reads a Security posture activity that became queryable up to 14 days after its `created_at`. Keying the alert to the moment the integration stored the activity is the alternative, and Anthropic covers that approach in its guidance titled "Detect changes in Security posture".